The MCP Transports Working Group, part of the Model Context Protocol project, produces four kinds of output: transport proposals, SEPs (the form in which a solution is presented to Core Maintainers), implementation evidence and guidance. It keeps its current technical focus, proposal strategy and supporting detail in the GitHub repository `modelcontextprotocol/transports-wg`. That repository has a mission statement of its own, which adds supporting context but cannot widen the boundaries set by the group's charter.